Prompt caching plays a cost-saving role in the Claude Cookbook's "Session memory compaction" recipe (January 2026). The recipe updates session memory, a structured summary of a long Claude conversation, through background requests to the Claude API, and it applies prompt caching to those requests. According to the recipe, this lowers the cost of background memory updates by about 80%. Caching works only when the message prefix structure stays identical from one request to the next.